**Q: On Claude Fable 5.1, I changed the top-level effort setting halfway through a long chat, but the replies didn't shift much. Is something broken?**

That matches a known behavior of Claude Fable 5.1. Changing the top-level effort value between requests steers this model less reliably, because its earlier replies were written at the previous level and it tends to stay consistent with them.

Switch to per-message effort, a beta feature that Claude Fable 5.1 supports. Keep the top-level value fixed, send the `mid-conversation-output-config-2026-07-01` beta header, and append a system message with the level you want:

```json
{"role": "system", "content": [], "output_config": {"effort": "low"}}
```

This method also keeps the cached prefix matching, whereas a top-level change can invalidate all or part of the cache.